A company with existing commitments can have its Claude charges arrive on one AWS invoice and retire fully against those commitments. Anthropic set out this billing model on May 11, 2026, when it announced general availability of a service giving AWS customers the full set of Claude Platform features. That service is the Claude Platform on AWS.